**A multi-file editing job that outgrows the context window**

An agent working through a large set of files produces more tool output than the context window holds, but it still has to know which changes are done. Clearing old results frees space, and a written record preserves the information. The Claude API provides both halves: context editing (beta) does the clearing, and the memory tool gives Claude memory files to write to beforehand and read from afterward. Developers using Claude Sonnet 5.6 or Claude Opus 5.6 should check that notes get saved early enough, because the API doesn't warn those two models as clearing approaches.